**Q: I just hooked up TestDino and honestly have no idea which project ID I'm supposed to give Claude. Does the test-runs skill handle that somehow, or am I stuck until I dig it up?**

The skill has a step for this. testdino-runs, the TestDino plugin's skill for inspecting automated test runs (in the anthropics/claude-plugins-community GitHub repository), tells Claude to call TestDino's `health` tool when the `projectId` is not known, or at the start of a session when the project is still ambiguous.

You can also ask for it directly. The TestDino README suggests this prompt in a new chat:

```text
Use the TestDino connector. Call health and tell me which projects I have access to.
```

According to the README, the reply should include your identity, your connector scope and the `projectId` values you can use in follow-up prompts.